**A tool list that can't change on the next turn**

Halfway through a conversation, a hotel concierge bot needs to report that a booking check is still in progress. The request is rejected for a missing tool, so the developer tries attaching an updated tool list to the next turn and finds that it can't be sent there.

The bot runs on a message thread of the Claude Messages API, which starts with a create request and goes on with continue requests. Async tools need an entry for the wait tool (named `wait`) in `tools` whenever `messages` hold a running or late result. A continue request can't send `tools`, so the entry can't be added that way. The fix is to replay the conversation in a new create request that declares the wait tool. Any custom tool named `wait` and its earlier calls must be renamed first.